Mei's plan for her Model Context Protocol (MCP) client is home-made: one callback address per sign-in provider, so that the address reveals who answered. Her list of providers keeps growing.

MCP proposal SEP-2468 (created 2026-03-25) considered requiring a unique `redirect_uri` per issuer and rejected it. With Client ID Metadata Documents (CIMD), the recommended registration approach, it cannot work: those documents are static and cannot enumerate every issuer. With Dynamic Client Registration (DCR) it is technically possible, but it is operationally expensive, and DCR's drawbacks in MCP deployments make it undesirable to depend on for a security property.

The proposal chose the `iss` parameter of RFC 9207, which names the authorization server in the response and works uniformly across registration approaches. Mei can validate `iss` whether her client registers through CIMD or DCR. The current MCP specification is authoritative for the requirements.